An IT manager at a college wants to automate several chores: opening accounts for new staff, closing them when people leave, collecting lecture recordings and counting attendance. She asks whether one Zoom interface covers all of it.

The Zoom REST API does, as described in the `build-zoom-rest-api-app` skill of the Zoom plugin in anthropics/knowledge-work-plugins. User provisioning automates creating, updating, deactivating and deleting users. Cloud recordings can be listed, downloaded and deleted with file-type filtering. Reports and analytics supply usage reports, participant data and daily statistics.

The skill's feature list also includes meeting management with full scheduling control; webinar operations with registrants and panelists; Team Chat channels, messaging and chatbots; Zoom Phone calls, voicemail and routing; Zoom Rooms device control and scheduling; and AI Companion, which covers meeting summaries, transcripts and AI-generated content.